Turn boundaries for `thinking_turns`, the unit that `clear_thinking_20251015` uses in its `keep` option, depend on what each user message contains. When a user message has only `tool_result` blocks, the assistant turn in progress continues. Every other user message opens a new turn. One consequence on the Claude API: if the final message of a request opens a new turn and `keep` has a value of 1, thinking is cleared from all earlier assistant turns. The strategy belongs to context editing, a beta that requires the `context-management-2025-06-27` header.